"Reliable knowledge cutoff" means the date through which a Claude model's knowledge is most extensive and reliable. Claude Mythos 5, the model for organizations verified through Anthropic's verification programs, has a reliable knowledge cutoff of January 2026. Its training data cutoff is a separate entry in the specifications, and that entry is also January 2026. The model was released later, on June 9, 2026.